# Questions and answers: `plugin_errors` entries in the TypeScript Agent SDK

**What is `plugin_errors`?**
It is an optional array on `SDKSystemMessage`, the Agent SDK's init message, that lists plugin load failures. The type declares it from Agent SDK v0.3.283 onward, and a session with no failures omits the key. An entry covers either a plugin that didn't load at all or one that loaded with a part missing, such as its hooks file.

**Which fields does an entry have?**
`plugin`, `type` and `message` are always there, and `path` is optional. `plugin` is the failing plugin's ID or a positional tag, `type` is the error category, and `message` is display text.

**Why does one entry say `inline[0]` where a name should be?**
The directory or archive that you passed in the `plugins` option failed to load itself. A nonexistent path and an invalid manifest are two causes.

**How do I tell which of my plugins it refers to?**
Match on `path`, which is present only for this kind of failure. The value is absolute. If the `cwd` option is `/srv/app` and the `plugins` option gave `./plugins/lint`, the entry reports `/srv/app/plugins/lint`.

**Can I switch on `type` exhaustively?**
No, the categories form an open set. Handle the ones you know and treat the rest as generic failures:

```typescript
function label(err: { type: string; message: string }): string {
  switch (err.type) {
    case "path-not-found":
      return `Check the path: ${err.message}`;
    case "manifest-validation-error":
      return `Fix the manifest: ${err.message}`;
    default:
      return `Plugin load failure: ${err.message}`;
  }
}
```